Access without the terms is a route that Anthropic reserves for companies with no promptable offering, meaning no product where outside people prompt the model and get open-ended responses. It gives a product for outside users the ability to use supported Covered Models (models that require data retention) under Legacy zero data retention. You request it from your account team or Anthropic support. The same company could accept the separate terms in the Verification Portal, offered after Enterprise Frontier Safeguards (beta) approval once an organization is set to **Customer use**. Pick the route before Finish setup.